Michele Catasta, President & Head of AI at Replit, tied the goal of opening up coding to the choice of model. His statement on Anthropic's Problem Solvers page reads: "To remove the barrier of entry to coding, the model makes the difference. Anthropic continues to have the best coding models on the market." The assessment is Catasta's own and names no particular model version.